**Q: Our site has staff photos for everyone. I assume smb-onboard just counts them and skips asking how big my team is?**

No, the interview answer still matters. Anthropic's Small Business plugin does have the smb-onboard skill look for team size signals while it reads an owner's website: staff photos, an "our team" section, or the number of locations listed. Its website-research reference is explicit about their role, though. They are "a cross-check on the interview answer, never a replacement for it." Claude is therefore meant to take the owner's own answer about team size from the onboarding interview and use what the site suggests only to check it.